Before each request, a screenwriting tool estimates how many tokens the uploaded script takes, subtracts that from the model's context window, and asks Claude for whatever output length is left. The arithmetic sits in a helper function that the developer would like to delete.

The Claude API has a stop reason for this case. A stop reason is the value that tells the caller why Claude's response ended. On September 29, 2025, Anthropic introduced `model_context_window_exceeded`, which lets developers request the maximum possible tokens without calculating input size. The screenwriting tool can skip the subtraction, ask for the maximum, and then check why the response ended. When the stop reason is `model_context_window_exceeded`, the limit reached was the model's context window, and the tool can treat the draft scene as possibly unfinished.